A plain-English document that the lawyer can edit, and never a YAML config file, is what setup of Anthropic's IP Counsel (ip-legal) plugin is supposed to put in front of a lawyer. The conversation that produces it is meant to feel like bringing on a sharp new paralegal whose questions were exactly the right ones. Both standards come from the plugin's `cold-start-interview` skill, found in the anthropics/claude-for-legal repository.